# Where Claude Code's screen reader mode stops

Claude Code's screen reader mode swaps the visual terminal interface for plain, labeled lines that VoiceOver, NVDA, or another screen reader reads in order. A few behaviors are not adapted to the mode, and a new user benefits from learning them early.

The first gap comes before any session begins. Claude Code does not switch the mode on when it finds a screen reader running, so the user has to opt in. The `--ax-screen-reader` flag covers one session, `CLAUDE_AX_SCREEN_READER=1` covers sessions started from one shell, and `"axScreenReader": true` in the user settings file covers every session on the machine.

A second gap concerns permission modes. Cycling through them with `Shift+Tab` produces a spoken announcement of the mode you land on, such as `[plan mode on]` or `[accept edits on]`. A change made by a command is not announced. Typing `/plan` enters plan mode, but the screen reader hears nothing about the switch.

Cost reporting follows a different schedule from the conversation. Claude Code announces costs once, in the summary it prints as it exits, and does not report them turn by turn. That summary carries the `Cost:` label and appears if the account shows costs.

Finally, the mode has no effect on non-interactive mode, which is what you get with the `-p` flag. Non-interactive mode already writes plain text, so there is nothing for screen reader mode to change there, and it remains an alternative when the goal is scripting.